`client.Messages.Create` in the Anthropic C# SDK sends a message request to the Claude API and is awaited for the response. It takes a `MessageCreateParams` object, which here sets `MaxTokens`, `Messages` and `Model`. The code imports the `Anthropic` and `Anthropic.Models.Messages` namespaces.

```csharp
using Anthropic;
using Anthropic.Models.Messages;

AnthropicClient client = new();

MessageCreateParams parameters = new()
{
    MaxTokens = 1024,
    Messages = [new UserMessageParam { Content = "Hello, Claude" }],
    Model = Model.ClaudeOpus5_6,
};

var message = await client.Messages.Create(parameters);
```